A warehouse-robotics startup is about to deploy a small service that gathers Claude spending overnight. The developer dislikes the idea of a powerful secret sitting on that machine indefinitely.

Because the startup has a Claude Console organization, it can avoid storing one. The service can call the Usage and Cost Analytics API (beta) through a Workload Identity Federation rule with the `org:admin` scope. It then receives short-lived tokens, and no long-lived key exists to leak.

An Admin API key also works, with three precautions. The collecting service gets a key of its own, the key is stored in a secrets manager, and it is rotated regularly. For a Console Admin API key, the developer can set a key expiration at creation time, which enforces the rotation.